Stale values are the thing to watch after a customer approves your app for a different Claude organization. The connection ID in your records points to the earlier connection, so overwrite it with the new `connection_id`. If your app uses the customer's OAuth tokens, save the new ones as well. Don't assume that the old spend cap still applies, because the first organization's cap for your app isn't carried over. The user profile shows **Linked** again through the new organization, which finishes the move in Linked billing, part of the Claude Platform OAuth beta.